Fine-tuning a language model with TRL on cloud GPU infrastructure, building and managing a dataset with SQL-based queries, evaluating a model, tracking experiments, and publishing a research paper can all happen inside Claude Code, according to one listing in the Claude plugin marketplace. The claim is made for the Hugging Face Skills plugin, whose description also covers training language models, not only fine-tuning them.